Controlling how much Claude thinks works differently after leaving Claude Opus 4.6, 4.5, or 4.1. Claude Opus 5.6 refuses a thinking budget in a Messages API request, and it refuses sampling parameters too, so delete those. Callers on Claude Models on Google Cloud (Google managed) additionally need an endpoint that is global or multi-region. The setting that takes the place of the budget is the effort level.